**Glossary: six Claude Managed Agents terms as they appear in Ruby code**

All calls below belong to the Ruby SDK's `client.beta` namespace.

**Agent toolset.** The built-in tools, added to an agent's `tools` array under the type `agent_toolset_20260401`.

```ruby
{
  type: "agent_toolset_20260401",
  default_config: {permission_policy: {type: "auto"}},
  configs: [
    {name: "web_fetch", enabled: false},
    {name: "web_search", enabled: false}
  ]
}
```

**`default_config` and `configs`.** The first holds the toolset's default permission policy. The second turns individual tools on or off, matched by `name`. The web tools should stay off unless the job needs the web.

**MCP toolset.** The `tools` entry for an MCP server, written `{type: "mcp_toolset", mcp_server_name: "github"}`. Its `mcp_server_name` repeats the `name` that the agent gave the server in `mcp_servers`. It can sit beside the agent toolset in one array.

**File resource.** An uploaded file attached to a session. It gets there either in the `resources:` array of `client.beta.sessions.create`, or afterwards, on an open session, through `client.beta.sessions.resources.add(session.id, type: "file", file_id: file.id)`.

**Memory store entry.** An item in a session's resource list that has no `id`. Code that prints IDs filters it out by its Symbol type:

```ruby
client.beta.sessions.resources.list(session.id).data.each do |entry|
  puts "#{entry.id} #{entry.type}" unless entry.type == :memory_store
end
```

**Archived environment.** The result of `client.beta.environments.archive(environment.id)`. It is read-only, and the sessions that already exist in it continue. Archiving fits an environment that sessions still reference, because deletion requires that none do.